An audiobook publisher's chapter-splitting agent is active again after a two-hour halt, yet the long job on a 40-chapter novel hasn't moved, and the developer keeps refreshing the output folder.

The job is a workflow run on a self-hosted Claude Managed Agents server. Workflow runs that paused along with the agent stay paused after the agent is unpaused. To get this one going, the developer sends the run's session a message that asks the agent to resume it.

Waiting has a cost: the time a run spends paused counts toward its time limit, so the two hours are already used, and more is used while nobody sends that message. If the run ends after the unpause, such as at its time limit, the agent can start a turn with no message at all.